**Anthropic SDK for Rust 0.1.0**

Version 0.1.0 of the Anthropic SDK for Rust was the library's first public beta release, and it was dated 2026-12-16. It opened the SDK's release history: version 0.2.0 carried the same date, and 0.3.0 followed on 2026-12-18. Anyone tracing how the Rust SDK evolved begins at 0.1.0, which came out as a public beta.